The FINNY connector, which is listed in the Claude marketplace, lets users follow the progress of their recent prospect uploads to FINNY. Since the connector works through plain-language requests, a FINNY user can simply ask Claude how a recent upload is going. One of the seven tools the connector provides is `get_upload_status`.